What a Python MCP server returns should be shaped for the agent that reads it. Error messages should steer the agent toward correct usage, response formats should be optimized for efficient use of the agent's context, and identifiers should be human-readable where that is appropriate. Anthropic's mcp-builder skill places these three checks, meant for before an implementation is finalized, in the Strategic Design part of its Python guide's quality checklist.